**Worked example: a long price comparison with Claude in Chrome**

Priya, a Max plan subscriber, opens the Claude in Chrome side panel and asks Claude to compare laptop prices across a long list of retailer sites. Her side panel runs as a Claude Cowork session, and she has left its default mode in place. That default, "Automatically approve," has Claude keep working continuously and stop only when an action needs her approval.

Partway through, performance drops. She closes the tabs she no longer needs, freeing browser resources, and splits the job into smaller steps of a few retailers each. Both are the recommended responses to performance issues.

On one site, Claude's actions stop working correctly. Priya confirms that Chrome is on the latest version, disables a coupon extension that might interfere with webpage interaction, refreshes the page and starts the task again.

Later she notices that less of her usage limit remains than an afternoon of chatting would have left. This is expected. Usage limits apply across interfaces, so Claude in Chrome draws on the same plan limits as Claude and Claude Code. Browser interactions are more compute-intensive than regular chats, and a long-running workflow can use more of the allocation still.

One response listed a price she disagreed with, so she gives it a thumbs down in the side panel, where thumbs up and thumbs down are available on Claude's responses. Had Claude behaved unexpectedly, she would have reported suspected prompt injection. A technical issue or account problem would have gone to Support.